**I archived a `wag` credential so I could recreate it with a new URL, and now its scope is blank. What happened?**

That's expected. In Claude Managed Agents, an archived `wag` credential (a workload authorization grant, in beta) has no value for `scope`, `aud_tenant`, or `issuer`. For that reason, write down the current values before you archive anything.

Recreating was the correct approach. Only `display_name` and `metadata` can be updated on an existing credential, while the fields in `auth`, including `mcp_server_url`, can't. The full sequence for changing an `auth` field is to record the credential's current values, archive or delete the credential, and then create a new one. All of your `wag` credentials share the same issuer.